`navigate`, a member of the beta browser toolset in Anthropic's Python and TypeScript SDKs, executes script in the current page when its URL uses the `javascript:` scheme. This happens even with `javascript_exec` off. The `confirm` approval callable sees only a `navigate` call, so one that gates just `javascript_exec` and `file_upload` approves it. Your driver must refuse such URLs. In Anthropic's example setup, the URL policy, which checks the URL of a `navigate` call, rejects them before `confirm` runs.